A full novelty analysis needs a prior-art search, so a first-pass screen can only catch problems that are evident from what the disclosure itself says. Ambiguous cases get a 🟡 flag, meaning they need a further look, and the search resolves them later. That limited check is the novelty screen, the first screen in the invention-intake skill that Anthropic publishes in the ip-legal plugin of its claude-for-legal repository.